Keeping sense-making ahead of building is what Anthropic calls the "prime directive" for founders at a startup's Idea stage. The concern is that agentic coding assistants are as enthusiastic about a flawed premise as about a great idea when generating, testing, debugging and refactoring code, so a founder can drift off course unawares. The result is commitment to a product path whose worth was never validated, which Anthropic's Founder's Playbook for AI-native startups terms premature scaling.